An auditor reviewing a client's setup sees that one ledger entry fits two different grouping rules. She asks whether it could land in one group today and the other tomorrow.

In TRES Finance it will not. The engine processes rollup rules, which claim matching sub-transactions, one by one in order of their id (the primary key). A sub-transaction that matches multiple rules is therefore always claimed by the same rule, consistently. This is why the tres-rollup-review skill in the TRES Finance plugin for Claude Code treats overlap between rules as non-blocking. It reports an overlap as a note so the user is aware of it, and it does not drop a rule or force a split on that ground alone.